The `/revise-claude-md` command, part of the claude-md-management plugin in Anthropic's claude-plugins-official repository, opens with a frontmatter block, the header between `---` lines at the top of the command file. That block holds the command's description and an `allowed-tools` field listing three tools: Read, Edit and Glob.

```
---
description: Update CLAUDE.md with learnings from this session
allowed-tools: Read, Edit, Glob
---
```